**Q: Our Slack bot drafts team updates, and sometimes one reply has to be very short without affecting later replies. Python example?**

Append a turn-scoped system message after the user turn. It's a beta feature of the Claude Messages API, so with the Python SDK you call `client.beta.messages.create` and pass the beta name in `betas`. Setting `clear_at` to `"next_user_message"` means the model gets the reminder now and stops getting it once a later user message exists.

```python
client = anthropic.Anthropic()

response = client.beta.messages.create(
    model="claude-opus-5-6",
    max_tokens=4096,
    messages=[
        {
            "role": "user",
            "content": "Draft a short status update on the database migration for the team channel.",
        },
        {
            "role": "system",
            "clear_at": "next_user_message",
            "content": "The reader is on call: keep this reply under 50 words.",
        },
    ],
    betas=["mid-conversation-system-clear-at-2026-08-21"],
)

for block in response.content:
    if block.type == "text":
        print(block.text)
```

The loop prints only the text blocks.